After Claude produced a long migration plan, Mei, a database administrator, pressed `Ctrl+G` in Claude Code to write her feedback in her external editor. The commented copy of the plan began partway through, with the early steps missing, and she suspected a bug.

This is how Claude Code's `externalEditorContext` setting works. When that global config key is `true` in `~/.claude.json`, the editor buffer starts with Claude's previous response as `#` comment lines, but Claude Code keeps only the last 50 lines of that response. It marks the cut with this line:

```text
# … (earlier output truncated)
```

Seeing that marker tells Mei that the response ran past 50 lines and that its beginning, not its ending, was left out of the buffer. The comment lines are for reference only and are removed when she saves.